**I assumed Claude has to guess a deferred tool's exact name to find it, so I kept descriptions to a couple of words. Do descriptions matter?**

They matter. On models that support the Claude API's tool search tool, such as `claude-opus-4-6` and `claude-sonnet-4-6`, Claude uses the regex variant with broad patterns like `".*weather.*"`, not exact matches. Descriptions are among the fields searched, together with names, argument names and argument descriptions. A deferred tool, one that loads only when a search discovers it, is easier to find when its description includes common keywords. For a tool named `get_conditions`, a description such as "Get current weather for a location" matches `".*weather.*"` even though the name doesn't contain that word.